**Phase 2 of `eval-audit-and-sweep` and its tau2-bench companion file**

Phase 2 is the sweep phase of `eval-audit-and-sweep`, a Claude Code skill from Anthropic's "Picking the Right Model" workshop. A sweep runs one eval across models and inference parameters such as extended thinking and effort. In this phase the skill reads a companion file written specifically for tau2-bench, Sierra's benchmark for agentic tool use. From that file it already knows three things: where to patch the harness for thinking/effort, which 20 stratified airline tasks to use, and how to read the results.